An equity research analyst needs to show his portfolio manager what a company might be worth if things go well, go as expected, or go badly. His draft says only that growth could be strong or weak.

The scenario analysis table template in the competitive-analysis skill of the Market Researcher plugin, part of Anthropic's anthropics/financial-services repository, sets a format for this. Found in references/schemas.md, it has three rows, Bull, Base and Bear. Each row carries a probability as a percentage, a valuation in billions of dollars, and key assumptions.

```
| Scenario | Probability | Valuation | Key Assumptions |
|---|---|---|---|
| Bull | XX% | $XXB | [Specific, quantified] |
| Base | XX% | $XXB | [Specific, quantified] |
| Bear | XX% | $XXB | [Specific, quantified] |
```

The assumptions should be specific and quantified, so his vague wording needs numbers. The repository notes that its agents do not make investment recommendations and that every output is staged for human sign-off.